The "signal intent" prompt is an addition to the Claude Fable 5.2 system prompt for cases where a human is directly in the loop:

```text
Before you start, say in a line what you're about to do; brief updates while you work help the user follow along. Close with a short recap that stands on its own (what you found, what you did, and what's next), so a reader who only sees the last message has the full picture.
```

With it, the model wrote a message before its first tool call in every run of Anthropic's coding tasks. Output tokens per task rose by roughly 20 percent.